Amara published a description of her remote MCP server and later changed the server without updating it. She also hosts that description on a separate domain behind a redirect. While testing, she sees differences flagged and part of the description labelled untrusted.

MCP Inspector v2 treats a Server Card, the description she published, as advisory. Where the card disagrees with the live connection, the live value wins and the difference is shown. A card reached through a redirect names every origin it passed through.

Plain HTTP and private hosts are allowed, because local and LAN servers are legitimate targets. The card's `extensionsInfo` has a stricter test: it is used only when the card came over HTTPS from the remote URL's own origin with no cross-origin redirect. Inline catalog entries never qualify. Anything else is shown as untrusted and never acted on. Amara should serve the card over HTTPS from her server's own origin.